The litigation-legal plugin in Anthropic's claude-for-legal repository keeps its house practice profile, covering risk calibration, landscape and style, in `~/.claude/plugins/config/claude-for-legal/litigation-legal/CLAUDE.md`. A user can update that profile in three ways. The first is to re-run setup, the second is to edit the `CLAUDE.md` file directly, and the third is to tell one of the plugin's skills to record a new position. Setup is the cold-start interview, which is invoked with this command:

```
/litigation-legal:cold-start-interview
```